Re-running failures at higher effort is a cost technique for the Claude API that needs a usable failure signal, such as tests, a checker or a validator. Every task runs first at a low `output_config.effort` setting, and only the tasks that fail are repeated at a higher one. In Anthropic's coding runs, this held or slightly beat the pass rate of running everything at the higher setting, for a little over half the cost, with the failed cheap attempts counted. It applies to models that expose an effort parameter, and the figure is directional.